`helm uninstall` is the recovery step after a failed first install of a self-hosted Claude Managed Agents chart on Kubernetes. Run it for the Helm release whose `helm install` failed, and only then attempt the install again. The server's release is named `cma-server` and is installed in the namespace `cma-server`, so that is the release to uninstall when the server chart fails on its first attempt.